A 400 error for both `thinking: {"type": "disabled"}` and `thinking.type` `"enabled"` is expected in the Claude Messages API on ten models: Claude Sonnet 5.5 and 5.6, Claude Opus 5.5 and 5.6, Claude Mythos 5, 5.1 and 5.2, and Claude Fable 5, 5.1 and 5.2. Omitting `thinking` entirely works on each of them and gives adaptive thinking, where the model itself settles whether to think and how much.